A plant manager opens a page generated by the Claude for Manufacturing plugin and wonders why it looks so plain, with no large image across the top and no color fades. She had half expected something like a product website.

The plainness is deliberate. The plugin's artifact style guide, the shared rules for how its HTML pages look, says decoration is not the point. It treats the pages as operating tools for a plant: a data quality report, a morning production report, a bad-actor ranking, a cost-basis sheet. For tools like these, the guide holds that legible and defensible beats flashy. It therefore rules out hero banners and marketing gradients, and it states the aim in one line: "A shop drawing, not a landing page."